Claude Platform on AWS and Claude Models on Google Cloud (Anthropic managed) match the Claude API in OpenTelemetry API support. On all three, the Messages API and Managed Agents each have the status Available, for all models. OpenTelemetry (OTel) is the vendor-neutral standard used to trace requests, tool uses, and sessions so that they can be viewed in an existing observability platform. Choosing either of these cloud platforms over the Claude API removes neither API from the traceable list.